# Timeline: one afternoon in the life of a message thread

A message thread (beta) is a best-effort, server-side copy of a conversation on the Claude Messages API. This timeline follows a trip-planning chat through one.

**14:00.** The app sends a create request. Response A comes back and is stored, and a 5-minute expiry window opens.

**14:03.** The app continues from A and receives B. Because the API stored B, the 5 minutes begin again. A is now used up: every response `id` can be continued a single time, and a thread only grows at its end, so the next request must name B.

**14:12.** The traveler returns after nine idle minutes. The thread expired 5 minutes after its last request, and the continue from B fails with a 404 `thread_not_found`. The API deletes the stored data no more than 1 hour after its last use.

**14:12, moments later.** The app replays. It takes the full conversation from its own records and sends a new create request with `system` and `tools`. Response C arrives, and later turns continue from C.

**14:14.** The traveler attaches a photo of a train timetable, the first image in a text-only conversation. Adding something the stored conversation can't take is another cause of `thread_not_found`, so this request can fail well inside the window, and the remedy is another replay.

A third cause did not occur here: the API may not store a turn at all, for example when a fallback model wrote it or when `max_tokens` cut off its closing tool call. If the continue that directly follows a replay also returns `thread_not_found`, the API may be unable to store the conversation, perhaps because it is very large. The app should then send it with no `thread` field.